Invoice reminders, bug forwarding and newsletter cleanup each have a worked example in Anthropic's email-agent demo, part of the claude-agent-sdk-demos repository. Reminding a specific vendor about an invoice is shown in `templates/send-payment-reminder.ts`. Passing bugs to engineering along with an AI analysis appears in `templates/forward-bug-report.ts`, and archiving newsletters from particular sources is covered by `templates/archive-old-newsletters.ts`. All three belong to the action-creator skill, which writes templates for one-click email actions that appear as buttons in the demo's chat.